**Who authored the schema?**

Take two tools in one Claude API application: an order lookup function and a tool for shell commands. The developer wrote the schema for the first. For the second, Anthropic published the schema and trained Claude on it. The application has to run every call to either one and send back the `tool_result`. The lookup is a user-defined tool, and the shell tool is bash, an Anthropic-schema client tool like memory, text editor, computer use, and browser use. Both kinds are client tools.